After a developer raises or removes a session budget in Claude Managed Agents (beta), the dynamic workflow runs that the budget paused pick up their work, and each one announces this on the stream every time it happens. That announcement can't be counted on for every kind of resume, since one following an interrupt may pass without it. Event handlers therefore need to accept both repeats and gaps in `workflow_run.status_running`.